**`claude-sonnet-4-6` and `claude-haiku-4-5` accept every advisor**

`claude-sonnet-4-6` and `claude-haiku-4-5` can be paired, as executors (request `model`), with all 17 models able to act as advisor in the Claude API's advisor tool (beta). No other executor accepts `claude-sonnet-4-6` in the tool definition's `model` field. The two are not symmetrical in the advising role: `claude-haiku-4-5` is absent from the 17 and is an invalid advisor for every executor, itself included. An invalid pairing returns `400 invalid_request_error`.